**I've been poking around our Anthropic workspaces in Terraform, and my understanding is that the storage region is locked in once a workspace exists. Have I got that right?**

Yes. In the Anthropic Terraform provider, the `anthropic_beta_workspace` data source reports the geographic region for workspace data storage as `data_residency.workspace_geo`, and that value is immutable after creation. Its only available value is "us". Keep it apart from the two inference settings in the same block: `default_inference_geo` ("global" or "us") is the geo applied when requests omit the parameter, and `allowed_inference_geos` lists the permitted inference geos, while `workspace_geo` concerns where the workspace's data is stored.